**Q: Numbers please. How much cheaper is Claude Haiku 5.5 per right answer, and what's the accuracy hit?**

On GPQA Diamond, Claude Haiku 5.5 at `medium` effort (its default) answered 85% correctly. Claude Opus 5.5 and Claude Sonnet 5.5 each reached 91%, so the gap is six points. In exchange, a correct answer from Haiku 5.5 cost about a twentieth of what it cost on Opus 5.5 and about a tenth of what it cost on Sonnet 5.5.

Anthropic also ran Haiku 5.5 at `medium` on a Claude Managed Agents task set of 79 tasks. It passed 93% of attempts, at about $0.011 USD per passed attempt. That pass rate comes from a single run, so confirm it on your own workload.